A status panel for Claude Managed Agents (beta) would mislead its users if it labeled a dynamic workflow run as active the moment `workflow_run.created` arrived. Execution may begin noticeably later, and a run that starts out paused might report `workflow_run.status_idle` before anything else. The panel should wait for the signal that execution has begun, which carries the run's `workflow_run_id` and is called `workflow_run.status_running`.